# Code review: Claude Code managed settings before a HIPAA rollout

An administrator at a Claude Enterprise organization is preparing computers for the HIPAA configuration. The proposal is to have an Owner add these keys to server-managed settings only, with nothing deployed to the computers:

```json
{
  "forceLoginMethod": "claudeai",
  "forceLoginOrgUUID": "xxxxxxxx-xxxx-xxxx-xxxx-xxxxxxxxxxxx",
  "allowedProviders": ["anthropic"],
  "cleanupPeriodDays": 30
}
```

**1. `allowedProviders` needs a second home.** With this key only in server-managed settings, a developer can still launch Claude Code on a cloud provider or a gateway. Also set it in endpoint-managed settings, the managed settings deployed to computers. Keep the server-managed copy, because an organization that uses server-managed settings should carry the same keys there.

**2. Old versions skip the check.** Releases older than v2.1.285 ignore `allowedProviders`. Adding this line to the same managed settings makes v2.1.163 through v2.1.284 refuse to start:

```json
"requiredMinimumVersion": "2.1.285"
```

Anything before v2.1.163 ignores both keys, so those computers must be updated.

**3. The ID is still a placeholder.** Ask an Owner to copy the organization ID from claude.ai/admin-settings/organization, and verify it before shipping. `forceLoginOrgUUID` makes Claude Code exit at startup when the claude.ai sign-in belongs to another organization, and a mismatched value does that to every developer signing in with a claude.ai account.

**4. The proposal overstates coverage.** Some sessions can still run without the HIPAA configuration when all four keys are deployed, such as Claude Console sign-ins and federation credentials.

**5. Add an acceptance test.** On a computer that has the settings, run `claude`, sign in with a Claude Enterprise account, and enter `/status`. Expect `Enterprise managed settings` on the `Setting sources` line, followed by a parenthesized source such as `(file)`. The `Allowed providers` line should read `Anthropic API (managed allowedProviders)`.